An inventory tool at a digital-signage firm has to read every alert URL registered with Anthropic, both in a busy organization and in a new one with nothing registered. The developer needs to know when to stop fetching and what "none" looks like.

The request is `GET /v1/organizations/webhooks`, the Admin API call that lists organization webhook endpoints (beta, Claude API, header `anthropic-beta: webhooks-2026-10-07`). One response carries up to 20 endpoints by default, and `limit` raises that to as many as 100. The stop signal is `has_more`. While it is `true`, take `last_id` from the response, send it as `after_id`, and fetch again.

The new organization gets an empty list:

```json
{
  "data": [],
  "has_more": false
}
```

An organization can hold at most 32 endpoints, so the busy one may need a second page at the default size.